**Four outcomes for a batched request**

Success, failure, cancellation and expiration are the four outcomes that a Claude API Message Batch reports for an individual request. A success appears as `"succeeded"` in a `MessageBatchSucceededResult`, and a failure as `"errored"` in a `MessageBatchErroredResult`. Cancellation is spelled `"canceled"`, with one l, in a `MessageBatchCanceledResult`, while expiration is `"expired"` in a `MessageBatchExpiredResult`. The string is found in the `type` field of each line's `result`.